"It runs fine on my laptop," says Yuki, the developer behind her agency's design-review plugin. New hires insist that it's broken for them, although everyone uses the same company catalog.

Files kept in Git Large File Storage (LFS) can explain this split in Claude Desktop on 3P. When a plugin marketplace repository stores a plugin's file in LFS, Claude Desktop installs a placeholder rather than the real file. However, a device that fetched the marketplace with Claude Desktop 20.12914.0 or earlier may still hold the full file. The plugin can therefore work on that device while failing for other users.

Yuki's working copy proves nothing about her colleagues' machines. She should look for `filter=lfs` in the repository's `.gitattributes` files and, if it's there, have the repository's owner restore the files as regular files.